**Getting spans out of a locked-down sandbox**

A logistics firm hosts its own sandbox for a route-planning agent on Managed Agents. Its web backend is already traced, but nothing arrives from the machine where the tools run.

A self-hosted sandbox needs two things before its OpenTelemetry spans reach you:

1. Set up Anthropic SDK tracing in the process that runs the environment worker, the component in the Python, TypeScript, and Go SDKs that runs the tools. Install the latest SDK, register a tracer provider (the object that creates spans and hands them to an exporter), point an OTLP exporter at your platform, and configure the SDK options.
2. Permit network traffic from the sandbox to your observability platform or OpenTelemetry Collector.

The two sides link up at tool results. When the worker sends one, the API span for that request is nested beneath the request's SDK span.